**Profiling only the three best-connected entities**

Of the 21 nodes in the Apollo graph built by the Claude Cookbook's Python knowledge graph notebook, three received a synthesized profile: Apollo 11, the Apollo program and John F. Kennedy Space Center. They were picked by sorting NetworkX nodes by degree, highest first, and keeping the top three. The profile returned by `summarize_entity` for each one is dumped from its Pydantic model and attached to the node as `G.nodes[node]["profile"]`. The selected list is called `hub_nodes`.

```python
hub_nodes = [n for n, _ in sorted(G.degree(), key=lambda x: -x[1])[:3]]
for node in hub_nodes:
    profile = summarize_entity(node)
    G.nodes[node]["profile"] = profile.model_dump()
```